The summarized range in Claude API on-demand compaction (beta `compact-2026-09-04`) is frozen from the moment the compaction request is sent. These messages stop being transmitted once the `compaction` block stands in for them, but they still matter. The kept turns, those that follow the block, are checked against the summarized messages in the state they had when that request went out. Leave them unedited in the interval between the request and the swap.